A per-call `conversation_id` in the Anthropic Python SDK sets the OpenTelemetry conversation ID for one Claude API request. It is passed through `client.with_options(open_telemetry=...)`, with the request chained onto the result. Because `with_options()` replaces the whole `open_telemetry` option, the dict begins with `**client.open_telemetry`, which carries the client's existing tracing settings along.

```python
from anthropic import Anthropic
from opentelemetry.sdk.trace import TracerProvider

client = Anthropic(open_telemetry={"tracer_provider": TracerProvider()})

message = client.with_options(
    open_telemetry={**client.open_telemetry, "conversation_id": "conv_42"}
).messages.create(
    model="claude-opus-5-6",
    max_tokens=1024,
    messages=[{"role": "user", "content": "Hello, Claude"}],
)
```